**I run our brand's organic social accounts more or less on my own, so I end up doing everything from brainstorming to reporting. How much of that does the Social Posts Skills - Automations.app plugin actually cover?**

Its Claude marketplace listing names a wide range of organic social work. For creating posts, it covers briefs, hooks, copy variants, carousel storyboards, short-video captions, threads and repurposing. For planning and checking, the listing names calendars, accessibility, link and CTA (call to action) review, and editorial approval. It also lists community drafts, UGC (user-generated content) rights, analytics and experiments. The plugin delivers all of this as 15 platform-neutral Agent Skills.